**Effort on the two Amazon Bedrock entry points**

The effort parameter controls how many tokens Claude spends on a response, trading thoroughness against token efficiency. In the Messages API it is `output_config.effort` on the request. In Managed Agents it is `effort` on the agent's model object or in a session's model override. Amazon Bedrock and Amazon Bedrock (bedrock-runtime) are separate platform entries, each with its own model coverage.

On Amazon Bedrock, the Messages API accepts effort for eleven models: Claude Fable 5.1, Claude Mythos 5.1, Claude Fable 5, Claude Mythos 5, Claude Opus 5.5, Claude Opus 5, Claude Opus 4.8, Claude Opus 4.7, Claude Sonnet 5.5, Claude Sonnet 5 and Claude Haiku 5.5.

Managed Agents on Amazon Bedrock covers seventeen: Claude Fable 5.2, Claude Mythos 5.2, Claude Fable 5.1, Claude Mythos 5.1, Claude Fable 5, Claude Opus 5.6, Claude Opus 5.5, Claude Opus 5, Claude Opus 4.8, Claude Opus 4.7, Claude Opus 4.6, Claude Opus 4.5, Claude Sonnet 5.6, Claude Sonnet 5.5, Claude Sonnet 5, Claude Sonnet 4.6 and Claude Haiku 5.5.

The longer list does not fully contain the shorter one. Claude Mythos 5 appears for the Messages API alone. In the other direction, seven models appear only under Managed Agents: Claude Fable 5.2, Claude Mythos 5.2, Claude Opus 5.6, Claude Opus 4.6, Claude Opus 4.5, Claude Sonnet 5.6 and Claude Sonnet 4.6.

Amazon Bedrock (bedrock-runtime) lists effort for the Messages API only, and its models are the same seventeen that Managed Agents covers on Amazon Bedrock. Claude Mythos 5 is therefore absent there, while Claude Opus 5.6 and Claude Sonnet 5.6 are present.